# Reference card: Projects and tags in Get Cost By Dimension

Applies to the Claude API's beta endpoint `GET /v1/organizations/analytics/cost`.

| Tool | Purpose |
|---|---|
| `claude_project_ids[]` | Keeps usage in given claude.ai Projects by exact ID (`claude_proj_...` or `chan_...`); usage outside a Project never matches |
| `group_by[]=claude_project_id` | Breaks cost out per Project |
| `group_by[]=tags.claude_project[<key>]` | Groups by a Project tag, such as `tags.claude_project[cost_code]` |
| `group_by[]=tags.claude_apps[<key>]` | Groups by a tag whose value can come from a chat, a session or a Project |

**Which value a `tags.claude_apps[<key>]` row shows.** Usage with no `claude_project_id` shows the chat or session's value. Other usage shows the Project's value, or null when the Project has none for that key. A value set on a chat or session while it is in that Project may or may not count.

**Counts.** Both tag kinds together are limited to 5, in addition to the 5 regular dimensions. Only 1 tag is accepted when `time_bucket_width` is "1h" or "1m".

**Exclusions.** Tag grouping cannot be used with `group_by[]=rbac_group_id` or `rbac_group_ids[]`. It returns 400 for a parent organization's API key and where the organization can't use these tags.

**Date ranges.** Tag grouping follows the date-range limits that govern `claude_project_id` grouping. For those limits:

- A single `tags.claude_apps[<key>]` key is treated as grouping by Project.
- Combined with `claude_project_id`, that key needs daily buckets or no buckets.
- Combined with a Project tag or another `tags.claude_apps[<key>]` key, it is treated as an additional dimension, although it still does not use up one of the 5 dimensions.